# How to Run /setup-zoom-mcp and Read Its Plan

This guide covers the `/setup-zoom-mcp` skill of the partner-built Zoom plugin for Claude, which is published in Anthropic's knowledge-work-plugins repository. The skill plans workflows that use Zoom's MCP (Model Context Protocol) connectors.

**1. Check what is connected.** If you need to know which tools are connected, or if you come across a placeholder that you don't recognize, consult CONNECTORS.md. The skill file points there for both purposes.

**2. Invoke the skill.** The usage line is:

```text
/setup-zoom-mcp $ARGUMENTS
```

The argument hint is `<AI workflow or MCP use case>`, so the text after the command should describe the workflow or use case that you have in mind.

**3. Expect two conditional steps.** Where MCP is appropriate, the skill instructs Claude to identify the likely Zoom MCP surface and the transport assumptions. Where MCP alone is not enough, it instructs Claude to define the REST API responsibilities separately.

**4. Review the output.** The skill specifies five items:

- Recommended MCP strategy
- Connector expectations
- Hybrid boundaries if REST is also required
- Risks and setup notes
- Relevant skill links

The third item is conditional. Hybrid boundaries belong in the plan when REST is required alongside MCP.

**5. Continue with a related skill if needed.** The skill file names design-mcp-workflow and choose-zoom-approach as the skills related to setup-zoom-mcp.